The revocation endpoint expects `token` for signing in with Claude, a Beta Service. A sign-in has no user profile, and its token response doesn't include a `connection_id`, so the token itself identifies what to revoke. A public client, meaning one that sends no client assertion, includes just two parameters: `client_id` and `token`. If a public client sends `connection_id` or `user_profile_id`, the endpoint answers with `unauthorized_client`, and the fix is to send `token`.